**Q: There's text at the far right of my Claude Code status line, sometimes about an update, sometimes about low context. My script doesn't print that. Where's it from?**

Claude Code puts it there. Outside fullscreen rendering, notifications share the row with your custom status line. System notifications such as auto-updates display on the right side of the row, and transient notifications, including the context-low warning, also cycle through this area. That explains why the text changes while your script stays the same. If a notification doesn't fit beside your status line, it moves to a row below. With fullscreen rendering, notifications get their own row instead.